**Q: Where do the query results go while the S&P Global tear-sheet skill builds an Equity Research Tear Sheet? I'd like to look at the raw numbers.**

Look in `/tmp/tear-sheet/`. The skill, from the S&P Global plugin in anthropics/financial-services, tells Claude to write results to intermediate files there immediately after each query:

```
/tmp/tear-sheet/company-profile.txt
/tmp/tear-sheet/financials.csv
/tmp/tear-sheet/segments.csv
/tmp/tear-sheet/valuation.csv
/tmp/tear-sheet/consensus.csv
/tmp/tear-sheet/earnings.txt
/tmp/tear-sheet/peer-comps.csv
```

`financials.csv` holds raw values, `valuation.csv` holds the multiples, and `consensus.csv` holds the estimates. `segments.csv` is skipped if no segment data is returned, and `peer-comps.csv` comes from the comps query, which runs only when the user provided comparable companies. Stock performance is the exception: it has no intermediate file, and that data goes directly into the document.